Logging why a batched Claude request failed takes two `error()` calls in a row, while collecting a successful reply takes a walk through content blocks, keeping those where `block.text()` is present. With the Anthropic Java SDK and the Message Batches API, both start from a `MessageBatchIndividualResponse`: the failure path is `failed.error().error()` under `errored()`, and the text path is `ok.message().content()` under `succeeded()`.

```java
String id = response.customId();
StringBuilder reply = new StringBuilder();
response.result().errored().ifPresent(failed ->
    System.err.println(id + ": " + failed.error().error()));
response.result().succeeded().ifPresent(ok ->
    ok.message().content().forEach(block ->
        block.text().ifPresent(text -> reply.append(text.text()))));
```